**Checklist: what to do between `tool_use` and `end_turn`**

This list covers a Python program on the Anthropic SDK that offers `claude-opus-5-6` one tool of its own, such as `create_calendar_event`, and expects a single call. `response` is the first Messages API reply and `followup` is the second.

1. **Treat `tool_use` as a handoff.** When `response.stop_reason` is `"tool_use"`, Claude is waiting on a result that the program has to produce.

2. **Find the call by type.** Text blocks might precede it, so search the content array:

   ```python
   tool_use = next(block for block in response.content if block.type == "tool_use")
   ```

3. **Execute the tool in application code.** A production system would call its calendar API with `tool_use.input`. A self-contained demo can hardcode the outcome:

   ```python
   result = {"event_id": "evt_123", "status": "created"}
   ```

4. **Rebuild the whole conversation.** The `messages` list for the second request contains the user's original message, then `{"role": "assistant", "content": response.content}`, then a user message with the result:

   ```python
   {"role": "user", "content": [
       {"type": "tool_result", "tool_use_id": tool_use.id, "content": json.dumps(result)}
   ]}
   ```

   Including the assistant message gives Claude the full history.

5. **Repeat the tool settings.** Pass the same `tools` and `tool_choice` values that the first request used.

6. **Read the answer by type as well.** With the result delivered, `followup.stop_reason` becomes `"end_turn"`, and the natural-language reply is in a text block:

   ```python
   print(next(block for block in followup.content if block.type == "text").text)
   ```

Step 6 assumes that one call completes the task. Tasks that need several calls use a loop that keeps running tools until `stop_reason` is no longer `"tool_use"`.